**Which models?** and **Peak tokens per minute** work together in the Claude Console's **Request higher limits** form for Claude Models on Google Cloud (Anthropic managed). The first selects the models that need higher limits. The second holds **Input** and **Output** figures, which apply to each selected model and describe per-minute peaks, not daily totals. Leave tokens read from the cache out of **Input**: for most models they don't count toward input-token limits, a behavior called cache-aware ITPM.